**Q: One of our managed settings files for Claude Code got corrupted, but we also deliver a valid policy another way. Shouldn't it fall back to the good one?**

It won't. When a deployed managed settings document is present but can't be parsed as a JSON object, Claude Code exits with code 1 at startup, even if another admin source delivers a valid policy. The line names the failed source first:

```text
<source>: Managed settings document could not be parsed as a JSON object; none of its settings are in effect. Fix or remove it.
```

Claude Code fails closed here on purpose. Settings in a document it can't parse can't be enforced, and starting anyway would run sessions without the organization's controls. Fix or remove the named document.